# Questions and answers for administrators: Claude Code 2.1.333

**Why doesn't `/team-onboarding` offer team sharing in some sessions?**
On Team and Enterprise plans, version 2.1.333 of Claude Code changed `/team-onboarding` so that team sharing is offered only in a session running on the user's claude.ai login.

**We have OpenTelemetry tracing turned on. Can people use Code Mode?**
Yes. The release made Code Mode available in sessions with OpenTelemetry tracing on. Every tool call issued by Code Mode's code now gets spans of its own.

**What happens to background work in an SDK session after the host goes away?**
Once the host is gone and no subagent is running, the session ends its background commands, monitors and wakeups. Setting `CLAUDE_CODE_PRINT_BG_WAIT_CEILING_MS=0` opts out of this behavior. The same change adds `keep_alive` lines to stream-json output.

**Our Amazon Bedrock users see "model identifier is invalid". Is the message more useful now?**
It is in one case: when Claude Code is unable to confirm a region prefix, `eu.` for example, the error reports this and says how to fix it.

**What about Macs where the sandbox won't start?**
When macOS refuses to start Claude Code's sandbox with the message below, the error now points to another sandbox as the likely cause.

```
sandbox_apply: Operation not permitted
```